Handover notes at a solar-panel installer list every date that the next on-call engineer must watch. One entry is blank: the signing files that the developer generated with OpenSSL so that Claude Enterprise could reach a site-survey MCP server.

Those files are the certificate authority (CA) for the MCP tunnel's "Your own CA" option, in which you create `ca.crt` and `ca.key` and the setup component reads them from `data/own-ca` on Docker Compose. The creation command passes `-days 1825`, so the CA lasts 5 years.

The expiry date isn't the deadline to write down. You replace your own CA more than 90 days before it expires. The entry in the notes should therefore count 1825 days from creation, step back more than 90 days from there, and schedule the replacement for that earlier date.